Lena's app turns meeting notes into summaries, and some of them end halfway through a sentence. The trouble began after she lowered a length limit in her Claude API request, expecting Claude to write more briefly.

That limit is `max_tokens`, a hard ceiling on tokens generated in a single response. The model never sees the value, so when a response hits the ceiling it is simply cut off mid-thought with `stop_reason="max_tokens"`. She can confirm the cause with the Anthropic Python SDK, where `MODEL` holds her model string:

```python
import anthropic
client = anthropic.Anthropic()

r = client.messages.create(
    model=MODEL,
    max_tokens=512,
    messages=[{"role": "user", "content": f"Summarize these notes: {notes}"}],
)
if r.stop_reason == "max_tokens":
    print("Response was cut off")
```

The fix is to raise the ceiling above her longest legitimate summary and to request brevity in the prompt.